For a lengthy technical argument aimed at a Model Context Protocol (MCP) working group or interest group, the right venue is the one that gets weekly triage: GitHub Discussions at https://github.com/modelcontextprotocol/modelcontextprotocol/discussions/, where a group can ask for a category of its own. A short question or a coordination matter fits a lighter venue that answers on a best-effort basis, which is the group's Discord channel.